Claude Platform on AWS serves the beta Retrieve a Telemetry Destination endpoint, which reads one OpenTelemetry destination, at the host `aws-external-anthropic.$AWS_REGION.api.aws`. The curl request is signed with SigV4 through `--aws-sigv4`, passes the AWS access key pair through `--user`, and adds the headers `x-amz-security-token` and `anthropic-workspace-id`.

```bash
curl https://aws-external-anthropic.$AWS_REGION.api.aws/v1/organizations/telemetry_destinations/$DESTINATION_ID \
    -H 'anthropic-version: 2026-10-21' \
    --aws-sigv4 "aws:amz:$AWS_REGION:aws-external-anthropic" \
    --user "$AWS_ACCESS_KEY_ID:$AWS_SECRET_ACCESS_KEY" \
    -H "x-amz-security-token: $AWS_SESSION_TOKEN" \
    -H "anthropic-workspace-id: $ANTHROPIC_AWS_WORKSPACE_ID"
```